**Can I correlate our telemetry with Compliance API data?**

*Our Claude Code and Cowork events land in our own monitoring stack, and another team pulls session transcripts from the Compliance API. I'd love to see both for the same person without guessing from timestamps.*

You can join them. OpenTelemetry (OTEL) events from Cowork and Claude Code use the same organization and user identifiers as Compliance API records. Match on those shared identifiers to line up the per-event telemetry streamed to your infrastructure with the retained per-session transcripts that you retrieve from Anthropic. The result lets you view one user's telemetry next to that user's session content.